**Q: I'm new to this. If one of my Claude Code subagents is going to call another one, does the inner one need a special kind of definition? And which model does it get?**

Nothing special is required. A nested subagent, meaning one spawned by another subagent and not by the main conversation, is defined in the same scopes as a top-level subagent, such as a user or project subagent.

As for the model, a nested subagent that you define runs by default on the model of the subagent that spawned it. If a reviewer subagent dispatches a verifier you defined, for example, the verifier's default is the reviewer's model.